Writing mock responses for a pet-supply retailer's integration tests, a developer needs to simulate two credential failures: an expired key and an absent one. She gives both mocks the same status, which doesn't match the Claude Compliance API.

A key of an accepted type, meaning a Compliance Access Key (`sk-ant-api01-...`) or Console Admin API key (`sk-ant-admin01-...`), that does not authenticate gets 401 Unauthorized on every endpoint. It is unrecognized, deactivated or expired, and needs re-enabling or replacing. A missing or wrong-type key normally gets the bare 404 `Not found` instead.

Her mocks need two exceptions, where a missing or wrong-type key also returns 401 `authentication_error`:

```text
GET /v1/compliance/organizations/{organization_id}/settings
GET /v1/compliance/organizations/{organization_id}/security_posture
```

On those two paths, a 401 can therefore mean either credential problem.